A Ruby developer building a recipe assistant wants Claude's reply to appear piece by piece, and she also needs the complete reply afterwards. Her draft plan involves a hand-written HTTP reader and a buffer that rebuilds the message.

The Anthropic Ruby SDK has a streaming helper for this job. `client.messages.stream` returns a `MessageStream`, which is an `Enumerable` that emits events and accumulates messages. She can walk through the events with `each` as they arrive, while the same object assembles the final message.

```ruby
stream = anthropic.messages.stream(
  max_tokens: 1024,
  messages: [{role: :user, content: "Suggest a quick lentil dinner."}],
  model: :"claude-sonnet-5-6"
)

stream.each do |event|
  case event
  when Anthropic::Streaming::TextEvent
    print(event.text)
  end
end

message = stream.accumulated_message
```

Here `anthropic` is her SDK client. One `MessageStream` covers both the live display and the finished `Message` object.